A developer at a coffee roasting chain is building a weekly email digest of each region's Claude Enterprise configuration. His template needs to know what the data looks like and how to format values that are sometimes a flag and sometimes a list.

The data comes from the Compliance API's effective organization settings endpoint, `GET /v1/compliance/organizations/{org_uuid}/settings`. Its response has four top-level fields, shown here abridged to one row and no keys:

```json
{
  "type": "effective_organization_settings",
  "organization_id": "91012d09-e48b-438e-a489-1bebfd8fa6f9",
  "settings": [
    {"name": "content_redaction_enabled", "type": "boolean", "value": true}
  ],
  "api_keys": []
}
```

Every row in `settings` carries `name`, `type` and `value`. The row's `type` determines the shape of `value` and is one of `boolean`, `integer`, `string_list`, `provisioning_mode` or `data_retention`. The template should branch on `type` to choose a format. Which rows appear varies by organization.